**Q: `conversation_preferences` vs `cowork_global_instructions` in the Compliance API: which setting is which, and does null mean the user never wrote anything?**

These fields come from the beta endpoint `GET /v1/compliance/organizations/{org_uuid}/user_preferences`, which serves Enterprise organizations. `conversation_preferences` is the "Instructions for Claude" text from the member's personal settings. `cowork_global_instructions` is the member's "Global instructions" text for Cowork, Claude's desktop agent. Both strings arrive with leading and trailing whitespace removed.

A `null` has three possible causes: the member hasn't set the text, the member has cleared it, or the API is withholding it after a domain claim or an account move. Don't read `null` as proof that nothing was ever written.